Keybindings in Claude Code remain partly active while a text field inside a dialog or panel has focus. Three kinds of keys still run their bindings:

- Keys that don't type a character, such as Enter, Escape, Tab and the arrow keys
- Any key pressed with Ctrl, Alt or Cmd
- The second keystroke of a chord already in progress, where a chord is a sequence of keystrokes such as `ctrl+k ctrl+s`

Other printable keys go into the field as text.